**Comparing the two skills in Google Analytics by Markifact**

The Google Analytics by Markifact plugin for Claude includes three components. One is a connector named Markifact, which connects to api.markifact.com. The other two are skills, named `getting-started` and `google-analytics`, and each has a description saying what it covers and when to use it.

| | `getting-started` | `google-analytics` |
|---|---|---|
| Subject | The Markifact plugin and its workflow | Google Analytics 4 (GA4), worked on through Markifact |
| What it covers | Discovering and running marketing operations, selecting connections and accounts, working with files | GA4 reports, funnels, real-time data, tracking audits and configuration changes |
| When to use it | Onboarding, or guidance on how the plugin's workflow runs | Reporting on GA4, auditing its tracking or changing its setup |

The difference lies in the subject. The description of `getting-started` does not mention GA4 at all. Its topic is how to use the plugin: how to find a marketing operation, how to run it, which connection and account to select, and how to handle files.

By contrast, `google-analytics` is about the analytics work itself. Besides reports, funnels, real-time data and tracking audits, its description covers changes to key events, custom dimensions and metrics, audiences and data streams.

A question such as "How do I choose an account in this plugin?" matches the stated purpose of `getting-started`. A request to add a custom metric or to view a funnel matches `google-analytics`.